Requesting an attorney review, preparing a document for upload and attaching a document to a review are three actions that each match the name of a tool in a Claude marketplace connector. The request matches `request_attorney_review`, the upload preparation matches `prepare_document_upload`, and the attachment matches `attach_document_to_attorney_review`. All three tools come with the LegalZoom connector for Claude, which pairs AI-powered document review with attorney guidance.